**How to get a Zoom SDK for an Android app**

These steps follow the Marketplace reference in the Zoom plugin, a partner-built Claude plugin in Anthropic's knowledge-work-plugins GitHub repository. They suppose a developer who wants the Zoom Meeting SDK, one of Zoom's software development kits, for Android.

**Before starting.** The plugin's reference marks one point as important: the Meeting SDK and the Video SDK are not available on public package managers and must be downloaded from the Zoom App Marketplace after signing in. Only the Web SDKs are exempt, since they can be had via npm. An Android build therefore has to go through the portal.

**Create the app.**

1. Open marketplace.zoom.us.
2. Sign in with your Zoom account.
3. Click **Develop → Build App**.
4. Choose the app type.
5. Configure the app settings.

**Download the package.**

1. Go to your app's **Download** section.
2. Select the platform. The choices are iOS, Android, Windows, macOS and Linux, and this project needs Android.
3. Download the SDK package.

**Handle the credentials.** A Zoom SDK app has two credentials, and both relate to a JWT (JSON Web Token), a signed token that carries a payload of data. According to the reference, the SDK Key is the value used in the JWT payload. The SDK Secret is what signs the JWT, and it must be kept secret.

A developer targeting iOS, Windows, macOS or Linux follows the same path and changes only the platform selected in the Download section.